**Q: I'm new to the Claude API. My code grabs the first content block and prints its text, but with Claude Sonnet 5.5 I sometimes get nothing useful. What's in that first slot?**

It may be a `thinking` block rather than a `text` block. A response is a list of content blocks, and Claude Sonnet 5.5 doesn't always put text first. Under adaptive thinking, the response can open with a `thinking` block, and with the default `display: "omitted"` that block's `thinking` field is empty. Under `thinking: {"type": "between_tools"}`, the mode without up-front thinking, it can open with a progress-update `thinking` block, which summarizes a note the model wrote about its work.

Loop over the blocks and handle each according to its type instead of relying on position.